The scientific-problem-selection skill in Anthropic's Bio-Research plugin lays out a workflow running from Skill 1 to Skill 9. Skill 1 generates the idea, Skill 2 evaluates feasibility, Skill 3 defines success metrics and Skill 4 determines flexibility. Skill 5 plans execution and evaluation, Skill 6 prepares for failure modes and Skill 7 provides pivot strategies. Skill 8 synthesizes the work into a coherent plan, and Skill 9 orchestrates the complete workflow. Under the flexibility principle, the nine skills work independently, sequentially or iteratively.